**Informed Consent in Order: A Timeline from the NIH/FDA Protocol Template**

FDA-Clinical-Protocol-Template.md, part of the clinical-trial-protocol skill in the anthropics/healthcare repository on GitHub, spreads consent across the life of a Phase 2 or 3 trial. Some steps below come from its instructions and some from its example text, which writers customize as needed.

**Before the trial begins.** The investigator should hold written approval from the Institutional Review Board (IRB) for the protocol, the written informed consent form or forms, and any other written information to be provided to participants.

**Before screening.** The protocol states whether a separate screening consent will be used. Without one, the study consent must be signed before screening procedures are conducted.

**Before the person agrees.** The example text starts the consent process at this point. The investigator explains the study's purposes, procedures and potential risks, and the person's rights as a research participant, in terms suited to their comprehension. The person reviews the IRB-approved form, asks questions, and should have the chance to discuss the study with family or surrogates.

**Before any study-specific procedure.** Per the example text, the form is signed and the process is recorded, with its date, in the trial's source document. The participant receives a copy, must be told that taking part is voluntary and that withdrawal is possible at any time without prejudice, and hears that declining will not adversely affect the quality of their medical care.

**During the study.** Consent continues throughout participation. Section 10.1.1.2 addresses re-consent for children who become adults or emancipated during the study, and its plans for children or other vulnerable participants should be consistent with Section 5.5, Strategies for Recruitment and Retention.